A developer tuning a recipe-suggestion app built on Claude has been improving its prompt over several evenings. Each time she returns, she has forgotten which round scored best and which cases she was allowed to read.

The `/claude-api hillclimb` workflow, which repeatedly runs a fixed eval, changes the app and reruns, keeps this on disk in `_state.json`. The file holds both loop state and report configuration, so the work survives an interruption. By default it sits in `.claude/hillclimb/<flow>/`.

```json
{ "current_round": 2, "reps": 2,
  "goal": {"target": "pass", "direction": "higher", "hold": ["cost_usd"]},
  "approve_each_round": false,
  "best": {"round": 1, "test_score": 0.70},
  "train_ids": ["case_01"], "test_ids": ["case_17"] }
```

Here the goal is a higher `pass` score while `cost_usd` holds. `best.round` is 0-indexed, with 0 meaning the baseline. The other keys are `harness_paths`, `harness_sha`, `metrics`, `perf_fields` and `prices`. Everything is optional except the split ids, `train_ids` and `test_ids`.